Improving a Zeeg AI phone agent from Claude follows three steps: its calls are reviewed through the Zeeg MCP tools, concrete changes to its prompt, greetings and routing are proposed, and the changes that the user approves are applied. The instructions for this sequence are in the `agent-tuning` skill, part of the Zeeg plugin listed in the Claude marketplace.